**Placing a sub-page or inline database in Notion**

A sub-page and an inline database both hang from a Notion page, so they share one parent type. Pages are created with `POST /pages` and databases with `POST /databases`, and each request body includes a `parent` that says where the new object goes. For either kind of object, the notion-api skill in Anthropic's claude-tag-plugins repository documents the Notion API's `page_id` parent:

```json
{"type": "page_id", "page_id": "..."}
```